Environment changes in Claude Tag reach new Slack threads. An environment is the sandboxed compute configuration that a channel's sessions run in, and it includes a network access setting. Editing an existing environment has a wide effect: the change reaches every channel that runs on that environment, not just the channel whose work prompted the edit. To see a change take effect, start a new thread.